A team that wants Claude Opus 5.6, Claude Opus 4.7, Claude Opus 4.6 or Claude Sonnet 4.6 to reason between tool calls on Microsoft Foundry finds them listed under only one hosting option. That is also true of Claude Fable 5, 5.1 and 5.2 and of Claude Mythos 5, 5.1 and 5.2. Messages API support for interleaved thinking names these models for Microsoft Foundry (hosted on Anthropic), and not for Microsoft Foundry (hosted on Azure).